**Is `client.messages.parse()` in the Claude TypeScript SDK only for Zod users? My schema is plain JSON.**

No. Wrap the plain schema in `jsonSchemaOutputFormat()`, and `parse()` accepts it without Zod installed:

```typescript
import { jsonSchemaOutputFormat } from "@anthropic-ai/sdk/helpers/json-schema";

const client = new Anthropic();

const response = await client.messages.parse({
  model: "claude-opus-5-6",
  max_tokens: 1024,
  messages: [{ role: "user", content: "Ticket: checkout is down, please fix today." }],
  output_config: {
    format: jsonSchemaOutputFormat({
      type: "object",
      properties: { summary: { type: "string" }, urgent: { type: "boolean" } },
      required: ["summary", "urgent"],
      additionalProperties: false
    } as const)
  }
});

console.log(response.parsed_output);
```

This uses structured outputs, the Claude API feature that makes the response follow a schema you send. The API returns JSON that conforms to that schema. The helper performs no validation of its own on the response, so violations of constraints the API doesn't support, such as `minimum`, go unnoticed.